Marta runs the catalog team at an online furniture shop. Minutes after submitting a large batch of product-description requests to Claude, she notices that her prompt template names last season's collection. She wants the job stopped.

The Message Batches API of the Claude API has an endpoint for this, Cancel a Message Batch:

```
POST /v1/messages/batches/{message_batch_id}/cancel
```

Its single path parameter, `message_batch_id`, is a string holding the ID of the Message Batch that should be canceled. If Marta's batch ID is `msgbatch_013Zva2CMHLNnXjNJJKqJ2EF`, she sends a POST to `/v1/messages/batches/msgbatch_013Zva2CMHLNnXjNJJKqJ2EF/cancel`. This works as long as the batch has not finished processing. Requests already in progress that cannot be interrupted may still complete before the cancellation is finalized.